**`target_id` in Get Bundle Target**

`target_id` is the string path parameter that selects which Bundle Target the beta Claude Tag endpoint Get Bundle Target returns from the Claude API. A Bundle Target is one Bundle attached to one Slack channel or workspace, and its identifier starts with `btgt_`. The value is never the identifier of the channel or workspace itself.

```
GET /v1/organizations/claude_tag/bundles/{bundle_id}/targets/{target_id}
```